**The starting point for measuring contextual retrieval gains**

An improvement to retrieval can only be judged against a reference score. For a knowledge base of 9 codebases and 248 test queries, simple embedding search found the right chunk about 81% of the time in the top 5 results, 87% in the top 10 and 90% in the top 20. The exact figures were 80.92% (Pass@5), 87.15% (Pass@10) and 90.06% (Pass@20). They came from `voyage-2` embeddings by Voyage AI searched with cosine similarity, the setup that the Claude Cookbook contextual retrieval guide of September 13, 2024 labeled "Baseline RAG".